On Claude models that keep previous thinking blocks, reasoning from a finished tool use cycle remains in the context when the next user turn begins. A developer who wants control over those leftover blocks from earlier turns can turn to context editing, the Claude API feature offering extra strategies for specialized context needs. The specific strategy that handles them is thinking block clearing.